**"Allow always" in Claude's tool approval requests**

"Allow always" is an option in the tool approval requests that Claude shows for custom connectors, which link it to remote MCP servers. It should be clicked only for a server and tool that the user trusts to run unsupervised. Each approval request deserves careful review, since a server's tools can create, modify or delete data in connected applications and take actions on the user's behalf.